**Q: Can I hand LangChain's intermediate steps straight to Claude as the scratchpad in an XML agent?**

They need converting first. In the Claude Cookbook's Python tutorial "Claude RAG agents with LangChain v1" (March 14, 2024, langchain 0.1.11), `agent_scratchpad` is an object passed within the agent logic that carries tool information, and it has to be transformed into XML before the LLM receives it. The tutorial defines a helper for that:

```python
def convert_intermediate_steps(intermediate_steps):
    log = ""
    for action, observation in intermediate_steps:
        log += (
            f"<tool>{action.tool}</tool><tool_input>{action.tool_input}"
            f"</tool_input><observation>{observation}</observation>"
        )
    return log
```

The function loops over `(action, observation)` pairs. For each one it writes the tool name, the tool input and the result in their tags, and it concatenates everything into a single string.